**Q: Does it matter which way I switch? Going up to a newer Claude model versus dropping down to an older one mid-chat, with thinking blocks in the history.**

It matters for the reasoning, though not for the request. As of 2026-09-03, the Claude API returns 200 in every direction. The difference lies in whether the earlier `thinking` blocks get used. Moving from Claude Opus 5 or Claude Fable 5 up to Claude Fable 5.1 keeps the blocks: they are fed to the model and counted in input tokens. Moving from Claude Fable 5.1 down to either of those older models leaves its blocks out of that call, and the dropped tokens are not billed. On a round trip back to Claude Fable 5.1, every block is read again, provided your client kept the history intact.